**Steering a Claude Managed Agents Session with Events**

A session in Claude Managed Agents is a running instance of an agent, and a client steers it by sending events. Each event is a typed object posted to `POST /v1/sessions/{id}/events`. The Python SDK exposes the same operation under its beta namespace as `client.beta.sessions.events.send(session.id, events=[...])`, where the `events` argument is a list.

A client can send six event types: `user.message`, `user.interrupt`, `user.tool_confirmation`, `user.custom_tool_result`, `user.define_outcome` and `system.message`. They fall into a few natural groups.

Two of them handle ordinary conversation and control. A `user.message` event delivers a user message to the session. A `user.interrupt` event interrupts the agent while it is running.

Another pair answers tool calls. When the agent calls a custom tool, the client supplies the result of that call with `user.custom_tool_result`. When a tool call has paused for approval, the client approves or denies it with `user.tool_confirmation`.

The event `user.define_outcome` starts a rubric-graded iterate loop, in which the work is graded against a rubric and iterated on.

The last type is the only one whose name lacks the `user.` prefix. A `system.message` event appends privileged system-level context to the session, and it is accepted only when the agent's primary model supports it.